**Choosing an API when answers must show their supporting text**

An engineer designing a document question-answering tool may be deciding between the Messages API and Claude Managed Agents. If each answer has to come back with parsed references, such as `cited_text` and a `document_index` that identify the supporting passage, only the Messages API provides that built-in output. Those references are produced by the citations feature, which is unavailable in Managed Agents whichever Claude model is selected.